`ZoomCCServiceListener`, `ZoomCCChatListener` and `ZoomCCVideoListener` are the listener types of the Zoom Contact Center Android SDK, according to the Android Reference Map. The map is a reference file in the contact-center skill of the Zoom plugin, a partner-built Claude plugin in the GitHub repository anthropics/knowledge-work-plugins. It gives listeners a heading of their own, placed between the SDK's core types and its enums.